`event_deltas%5B%5D` is the shell-safe spelling of `event_deltas[]`, the query parameter that requests live previews (events sent during generation) from a Claude Managed Agents stream. Bare `[]` is a glob pattern on a command line, so the brackets need protection. Percent-encoding them is one option, and quoting the entire URL is the other. Shown for the path portion of the URL:

```
/v1/sessions/{id}/events/stream?event_deltas%5B%5D=agent.message
"/v1/sessions/{id}/events/stream?event_deltas[]=agent.message"
```